**When a Skill operation does not finish in one request**

A lengthy job, such as generating and processing a large dataset with an Agent Skill, might span several calls to the Claude Messages API. The API can pause the operation and return a response before the turn is complete. Resuming requires sending that response back unmodified in the next request, so that Claude can pick up its turn. An application detects this situation by checking the response's `stop_reason`, which holds the value `pause_turn`.